One million output tokens cost $50 and one million input tokens cost $10 when the model is Claude Fable 5 (`claude-fable-5` on the Claude API). Both amounts are cut in half for work submitted through the Batch API. Prompt caching has separate rates on this model. Reading from the cache costs $1 per million tokens, and writing to it depends on duration: $12.50 per million tokens for the 5-minute cache and $20 per million tokens for the 1-hour cache.